**Is a Claude tool limited to its name, description and schema?**

No. A minimal user-defined tool in the Claude API's `tools` parameter consists of `name`, `description` and `input_schema`, but a single tool definition has room for more. One extra is the `input_examples` array of sample inputs. Further extras, all optional, are known as tool definition properties, and among them are `allowed_callers`, `cache_control`, `defer_loading` and `strict`. A definition that sets none of them is still complete.